An energy company plans to shut down one of two overlapping document-search integrations, and a developer must find which one employees' Claude sessions still call. Staff work in Cowork, Claude Code and Claude Science, so one matching rule won't cover everyone.

The Compliance API's local session messages endpoint (Claude Enterprise only; coverage of some products is in beta) exposes connector use, meaning calls to MCP servers, in two ways:

- **Cowork and Claude Code** call each connector tool under its own name. The `tool_use` block's `name` has the form `mcp__<server>__<tool>`.
- **Claude Science** reaches connectors from code that it runs through its `repl` tool, so no block is named after one. Parse the `repl` block's `input` string and look in the code for a call such as `host.mcp("<server>", "<tool>", ...)`.

The session's `product_surface` (`cowork`, `claude_code` or `claude_science`) tells the script which rule applies.